**Availability reference: models, platforms and data handling for the Claude memory tool**

The memory tool is an Anthropic-provided tool that lets Claude keep information in files that outlast a single conversation. Its status is stable, and all Claude 4 and later models can use it.

*Listed model IDs, grouped by family*

| Family | IDs |
|---|---|
| Fable | `claude-fable-5-2`, `claude-fable-5-1`, `claude-fable-5` |
| Mythos | `claude-mythos-5-2`, `claude-mythos-5-1`, `claude-mythos-5`, `claude-mythos-preview` |
| Opus | `claude-opus-5-6`, `claude-opus-5-5`, `claude-opus-5`, `claude-opus-4-8`, `claude-opus-4-7`, `claude-opus-4-6`, `claude-opus-4-5-20251101` |
| Sonnet | `claude-sonnet-5-6`, `claude-sonnet-5-5`, `claude-sonnet-5`, `claude-sonnet-4-6` |
| Haiku | `claude-haiku-5-5`, `claude-haiku-4-5-20251001` |

*Platforms, each with stable status*

- Claude API
- Amazon Bedrock
- Amazon Bedrock (bedrock-runtime)
- Claude Platform on AWS
- Claude Models on Google Cloud (Anthropic managed)
- Claude Models on Google Cloud (Google managed)
- Microsoft Foundry

*Storage*

The memory tool operates client-side, which means that Anthropic does not host the memory files. Claude issues a request for a file operation, and the developer's application performs that operation on its own infrastructure. The choice of where the data sits and how it is kept therefore belongs to the developer.

*Data retention*

The feature is eligible for ZDR (zero data retention), with one exception to check: restrictions apply to Covered Models. Retention of the memory files themselves follows from the client-side design. Because the files are held in storage that the application runs, the developer controls how long they are retained.